Some Anthropic-defined tools on the Claude API need no local implementation, because the server executes them. Searching the web and running code are two such capabilities, unlike bash and text editor, whose `tool_use` the application handles itself. To request them from the Anthropic Go SDK, set `OfCodeExecutionTool20260120` to a `CodeExecutionTool20260120Param` and `OfWebSearchTool20260318` to a `WebSearchTool20260318Param`, each in its own `Tools:` entry.

```go
Tools: []anthropic.ToolUnionParam{
    {OfCodeExecutionTool20260120: &anthropic.CodeExecutionTool20260120Param{}},
    {OfWebSearchTool20260318: &anthropic.WebSearchTool20260318Param{}},
},
```